**What's a safe way to escalate the token limit on truncation in TypeScript without retrying endlessly? Using Claude's `toolRunner`.**

Watch for the `max_tokens` stop reason, which marks a truncated response, and set a ceiling. Given a `runner` from `client.beta.messages.toolRunner()` (beta):

```typescript
const MAX_TOKEN_CEILING = 8192;

for await (const message of runner) {
  if (message.stop_reason === "max_tokens") {
    const current = runner.params.max_tokens;
    if (current >= MAX_TOKEN_CEILING) {
      break;
    }
    const doubled = Math.min(current * 2, MAX_TOKEN_CEILING);
    runner.setMessagesParams((params) => ({ ...params, max_tokens: doubled }));
  }
}
```

`setMessagesParams()` flags state as modified, so the truncated message is never appended and the next iteration repeats the same turn with the larger budget. Starting from 1024, the limit goes to 2048, 4096, then 8192, and a truncation at the ceiling hits `break`. Other turns leave state alone, so the runner appends as usual. Passing `max_iterations: 10` adds an overall bound.